Without the `execution_identity` field, an agent on Claude Platform on AWS cannot be put on a Managed Agents scheduled deployment (beta): the create request returns a 400 error. The field names the IAM role each run uses to create its session. Because that role is settable only at agent creation, the fix is a new agent that has one, followed by a deployment for the new agent.